A student working through an old Fortran project as coursework is curious about timing. He knows his modernization tool records usage, and he asks at which moments that recording actually happens.

The Code Modernization plugin for Claude Code gathers its usage counts with five small hooks, pieces of code that run at set moments. One runs when he types one of the plugin's commands. Another runs when a turn ends and the counts have changed. A third reacts to failure, meaning a tool call that errored or a model call that ended a turn. The fourth runs when one of the plugin's own scripts raises an error. The last runs once per plugin version on each machine, at the start of a session. Whichever hook runs, the plugin sends whole numbers only.